**Keeping Claude off a few sites, or on a few**

Rachel manages devices at an architecture studio and wants Claude to browse freely except for two distracting domains.

In Claude Desktop on third-party (3P), `builtinBrowserDefaultDomainPolicy` decides which sites Claude can open in the built-in browser. Unset or `allow` opens every site except the entries in `builtinBrowserBlockedDomains`, which suits Rachel:

```json
{
  "builtinBrowserEnabled": true,
  "builtinBrowserBlockedDomains": ["example.com", "*.example.org"]
}
```

The stricter value, `block`, opens only the entries in `builtinBrowserAllowedDomains`. In version 19.9903.0 and later, a site in `builtinBrowserBlockedDomains` also stays blocked under `block`, even when an allowed entry covers it.

Two things hold under either value. A site that Anthropic's site safety check blocks stays blocked to Claude, even when the allowed list names it. The policy and its lists don't apply to `localhost` or other loopback addresses.